**I connected Slack after setting up ai-governance-legal. I gather I can get the plugin to notice it without sitting through the whole interview again. Correct?**

Correct. The cold-start-interview skill in Anthropic's claude-for-legal repository has a `--check-integrations` flag for this case. It re-scans the available MCP connectors and refreshes the `## Available integrations` table in your practice profile, the plugin's CLAUDE.md config file, without re-running the full interview.

```
/ai-governance-legal:cold-start-interview --check-integrations
```

The flag is meant for use after you set up a new connector, such as Slack, document storage or scheduled-tasks.